Noor, a contractor joining a client's project, put the gateway key she was given into `ANTHROPIC_CUSTOM_HEADERS` and set no other credential. She also set `CLAUDE_CODE_ENABLE_GATEWAY_MODEL_DISCOVERY=1`, but the client's models never reach her `/model` list, and the gateway logs show no `/v1/models` call from her.

Claude Code skipped gateway model discovery, its startup lookup of models on an Anthropic Messages gateway. It does so whenever neither the `Authorization` value nor the `x-api-key` value resolves, and a credential passed only through `ANTHROPIC_CUSTOM_HEADERS` doesn't count.

She can confirm this by starting a session with `claude --debug` and searching the debug log for a `[gatewayDiscovery] skipped` line. The fix is to supply the credential through something those headers draw on, such as `ANTHROPIC_AUTH_TOKEN`, `ANTHROPIC_API_KEY` or `apiKeyHelper`.